`gateway.config.routes` is the setting in `values.yaml` that holds routes for a Helm deployment of MCP Tunnels, the private beta feature connecting Claude to MCP servers in a private network. Each route maps a subdomain prefix to an upstream MCP server URL. At least one route has to be added under this key after the chart's default values file is downloaded.